The migration is the database schema change that a new release of self-hosted Claude Managed Agents applies when you start it during an upgrade. It runs first, the server starts afterward, and it can't be undone. A long-running query can block it, and so can a long-running transaction. On Kubernetes, look at `pg_stat_activity` in your database and confirm that neither is present before you upgrade the server chart. Patch releases, which change only the third version number, include no migration.